**Which tools in the ngrok plugin for Claude handle documentation, and are there any general resource tools?**

The ngrok plugin in the Claude marketplace lists three documentation tools and two resource tools. The documentation tools all begin with `docs_`, while the resource tools end in `_resource`:

```
docs_search
docs_get_page
docs_get_error
get_resource
delete_resource
```

These five are the only names on the plugin's tool list that lack the `gw_` prefix. Every other listed tool, such as `gw_list_endpoints` or `gw_create_vault`, carries it. Among the listed tools, `delete_resource` is the single one with "delete" in its name.